Thinking blocks, the parts of a Claude API response that hold the model's thinking, have limits on reuse that depend on the model that produced them. On Claude Opus 5.5 and Claude Sonnet 5.5 they are tied to the model and the conversation. On Claude Opus 5.6 and Claude Sonnet 5.6 they don't carry to earlier models, and they work only in the account that produced them or one linked to it. Those two models also enforce the history-editing check, which covers edits to earlier turns, for every account.